**What `/claude-api preserved-thinking-migration` delivers**

`/claude-api preserved-thinking-migration` opens by settling scope, quality bar and baseline. While running, it presents a break profile, the causes in ranked order, and the measured result of every fix. It closes with two deliverables, the break profile and the changes. Its subject is preserved thinking, the Claude API check that invalidates `thinking` blocks after an edit to already-sent content on models including Claude Mythos 5.1, Sonnet 5.5+ and Claude Fable 5.2.